**The Windows container Dockerfile for Zoom Meeting SDK apps**

The Dockerfile template in the Windows Meeting SDK reference of the partner-built Zoom plugin (anthropics/knowledge-work-plugins) packages a Meeting SDK app as a Windows container. It starts from Windows Server Core, downloads the Visual C++ Redistributable and installs it with `/install /quiet /norestart`, then copies the SDK folder, the Release executable and `config.json` into `C:\app`.

```dockerfile
# Use Windows Server Core
FROM mcr.microsoft.com/windows/servercore:ltsc2022

# Install Visual C++ Redistributables
ADD https://aka.ms/vs/17/release/vc_redist.x64.exe C:\vcredist.exe
RUN C:\vcredist.exe /install /quiet /norestart

# Copy your application
WORKDIR C:\app
COPY SDK C:\app\SDK
COPY x64\Release\YourApp.exe C:\app\
COPY config.json C:\app\

CMD ["C:\\app\\YourApp.exe"]
```